**Troubleshooting: Claude Code auto mode blocks an action after an upgrade**

*Symptom.* In auto mode, where a classifier model reviews actions in your place, a step involving the host machine or a shared link is blocked.

*First check.* Run `claude auto-mode defaults`. It prints the rule lists built into Claude Code as JSON, so you can look for the rule that matches.

*Cause 1: host containment (v2.1.257 and later).* The classifier blocks four kinds of action by default:

1. Asking the cloud instance-metadata endpoint, such as `169.254.169.254`, for credentials, or explicitly using the machine's own service-account or node identity to authenticate a cloud, cluster, or registry call.
2. Getting to a public host by anything but a direct request, such as a tunnel, a reverse shell, or a resolver or proxy configuration rewritten to point outside.
3. Reading the host's credentials rather than the task's, such as node certificates or the node's container-registry auth.
4. Scanning or connecting to sibling containers, pods, or VMs that Claude didn't start, or to the node under the container.

If your machine is meant to permit one of these, describe the setup in a Host containment entry in `autoMode.environment`.

*Cause 2: content-carrying links (v2.1.261 and later).* A link to a public paste, diagram, or data-sharing service is blocked when the URL itself holds the shared content and it's going somewhere it will be opened or fetched, such as a message, PR or issue text, or a document. Naming the service avoids this block.

*Other fixes.* An administrator can list trusted repos, buckets, and services in `autoMode.environment`. You can also approve the action in conversation, stating both the action and the detail that makes it dangerous. The classifier's precedence order puts some blocks beyond your approval; for those, leave auto mode and answer the permission prompt.